Two developers at a logistics startup have argued for days about renaming a tool, each convinced that the label is why their agent misuses it. Neither has looked at the text that explains the tool's input.

The Claude Cookbook "Tool evaluation" recipe (September 2025, Python, model set to `claude-sonnet-4-6`) separates these questions, because its prompt has agents comment on tool names, input parameters and descriptions individually. In the sample report, the agents judged the name "calculator" clear and descriptive, and called the single `expression` parameter intuitive or straightforward. Their complaint lay elsewhere: the parameter lacked documentation of its syntax requirements and limitations, and errors with `^` and `sqrt()` followed.

The pair can evaluate their own tool with the recipe and check the Feedback section to see whether the agent faults the name, the parameter documentation or the description.